`cache_creation_input_tokens`, `cache_read_input_tokens` and `cache_creation` are the three cache fields of the `BetaUsage` object in the Claude beta Messages API.

```
cache_creation: BetaCacheCreation or null
cache_creation_input_tokens: number or null
cache_read_input_tokens: number or null
```

The field `cache_creation_input_tokens` counts the input tokens used to create the cache entry. Its counterpart `cache_read_input_tokens` counts the input tokens read from the cache. Both counts have a minimum of 0. The `cache_creation` field holds a `BetaCacheCreation` object, which breaks cached tokens down by TTL (time to live), or null.